**After many turns, my Claude API agent's transcript is full of old tool output it will never look at again. I'd rather not have anything summarized. Can I just get rid of the dead weight?**

Yes, with context editing. It is designed for long-running agents whose context goes stale over many turns, the usual culprits being old tool results and thinking that has already finished. Context editing clears tool results and thinking blocks according to thresholds that you can configure. It prunes rather than rewrites, so the transcript stays lean and no summary is produced. That separates it from compaction, the Claude API feature that summarizes earlier context when a conversation nears the context window limit.